**PDF pages extracted as images (Python Agent SDK)**

When pages of a PDF are turned into images during a read, the Python Agent SDK labels the `Read` tool's result with type `"parts"`. Code that wants the images takes them from the `ToolResultBlock` content, while `outputDir` names the extraction directory. The number of extracted pages is `count`, found in `file` together with `filePath` and the byte size `originalSize`. Which document page came first is given by `firstPage`, an optional key outside `file`.

```python
# output is a Read output dict with type "parts"
print(output["file"]["count"], output.get("firstPage"))
```